A freelance science journalist remembers underlining a passage about soil microbes months ago but cannot recall the exact words. He also has a fresh article he wants to keep and file properly. The Readwise plugin for Claude covers both needs. It lets users search their Readwise highlights and their Reader documents semantically, meaning by sense instead of by matching exact words, so a rough description of the passage is a reasonable place to begin. The same plugin can save new documents, create new highlights, move documents and tag them. The journalist can therefore look for the old passage, save the new article, highlight it, tag it and move it, all through the Readwise plugin.